**Q: How wide should text run under the frontend-design skill, and do serifs change anything?**

The default is a line length of less than 80 characters. The frontend-design skill, part of the frontend-design plugin in anthropics/claude-plugins-official, makes two adjustments for serif type. Serif typefaces can have slightly longer lines, and serif body text should get slightly more line-height, meaning vertical space between lines, than a sans-serif would. A page whose body copy is set in a serif may therefore run a little wider and should be spaced a little more openly than the same page in a sans-serif.